**Test plan: covering each branch of a Ruby Managed Agents event handler**

A handler for a Claude Managed Agents stream (Ruby SDK, `client.beta.sessions.events.stream_events`) is a `case event.type` statement, and each arm can be exercised with a stubbed event.

**Building stubs.** Received events carry a Symbol in `type`, so stubs need `:"agent.message"` and never the String form. The same holds for `evaluated_permission` (`:ask`) and `stop_reason.type` (`:requires_action`). String stubs could let a handler with String comparisons pass its tests.

**Cases to write.**

1. *Text output.* Given `:"agent.message"` with two blocks in `content`, the handler prints `block.text` for both.
2. *Built-in tool call.* Given `:"agent.tool_use"`, it logs `event.name` and inspects `event.evaluated_permission`.
3. *MCP tool call.* Given `:"agent.mcp_tool_use"`, the outcome matches case 2, because a single pattern covers both: `in :"agent.tool_use" | :"agent.mcp_tool_use"`.
4. *Error with a message.* Given `:"session.error"`, it reports the message and goes on to the next event, since the session's work can stay open.
5. *Error without details.* With `event.error` set to `nil`, it prints `unknown` and raises nothing:

```ruby
in :"session.error"
  puts "\n[Error: #{event.error&.message || "unknown"}]"
```

6. *Idle and waiting.* Given `:"session.status_idle"` with stop reason `:requires_action`, the loop continues.
7. *Idle for another reason.* With any other `stop_reason.type`, the loop breaks.
8. *Terminated.* Given `:"session.status_terminated"`, the loop breaks.
9. *Unhandled type.* An event type without its own arm lands in `else` and is ignored.

Only cases 7 and 8 should end the iteration. A simple way to check the others is to queue an `:"agent.message"` stub behind the event under test and assert that its text still gets printed.